A research coordinator notices that an intern, added to the lab's Claude Enterprise organization through automated provisioning, already holds a seat, although he won't need Claude until his second rotation. She assumes that anything set up automatically is out of her hands.

It isn't. Users provisioned via JIT or SCIM are given an Enterprise seat automatically when one is available, but anyone with the Admin role or above can adjust a member's status by hand afterward. Removing the seat assignment is one such change. The coordinator, who is an Admin, opens Organization settings > Members, finds the intern, and selects "No seat assigned" in the dropdown under **Tier**. He remains in the organization without access to Claude until a seat is assigned to him again.